**Estimation worksheet: advisor tokens per request**

This worksheet estimates output from the advisor model in the Claude Messages API's beta advisor tool (`advisor_20260301`), which a cheaper executor model consults for strategic guidance. It assumes `max_tokens: 2048` on the tool definition, the starting cap that Anthropic recommends.

**Line 1: the worst case.** The cap covers thinking plus text and is applied afresh to each advisor call; calls in one request do not draw on a common pool. A request with four consults can therefore produce up to 4 × 2048 = 8,192 advisor output tokens.

**Line 2: the uncapped baseline.** Two published figures exist, and they describe different work. Lighter workloads typically see 1,400 to 1,800 tokens of advisor output. Hard reasoning tasks draw far more, as Anthropic's benchmark (n = 40 per configuration) shows:

| Cap | Mean output tokens | Truncated calls |
| --- | --- | --- |
| unset | ~4,200 to 5,900 | n/a |
| 2048 | ~630 to 840 | ~0% |
| 1024 | ~370 to 480 | ~10% |

Treat these rows as a guide to the savings ratio (roughly 7x at 2048, roughly 10x at 1024), not as a universal baseline for advisor output.

**Line 3: the likely case.** The capped means fall well under the caps. The server tells the advisor how many tokens remain, and the advisor fits its response to that budget, so the setting is more than a hard cut. At 2048 the benchmark found near-zero truncation and no detectable quality degradation.

**Line 4: confirmation.** Accuracy differences among all three rows were within noise at this sample size. Replace every estimate above with measurements from your own workload before relying on it.